Checking claims for indicators of fraud, waste and abuse requires outside data to compare them with. In Anthropic's anthropics/healthcare repository, the healthcare plugin's fraud-detection skill gets that comparison data from two places: roughly 32 public reference tables and a folder of prose policy documents. Its detectors join claims against the tables, which are stored in `reference.duckdb`, while the documents live in `policy/`. To download the whole set, a user runs `node scripts/fetch-reference.js <quarter>`.